**Q: Claude Meetings: which plans, and which video platforms?**

As of Anthropic's announcement on November 12, 2026, Claude Meetings, the feature that adds Claude to video calls as a participant, was starting to roll out in beta on Team and Enterprise plans. Google Meet was the supported video conferencing platform at that point. Anthropic said support for other platforms was coming soon, without naming them. A team on a Team or Enterprise plan that holds its calls in Google Meet therefore matched the launch requirements for plan and platform, while a team using a different video tool had to wait for the later support.